Consider an agent of a self-hosted Claude Managed Agents deployment whose Keycloak user doesn't have the role for some scope. Its request to Keycloak still ends with a token. Nothing in the realm blocks that token from being presented to the MCP server, so the rejection has to happen there. The server's owner is responsible for setting it up, and what stops the token is the pair of checks on audience and scope.